The engineering lead at a telehealth company has told developers to strip every patient record out of a project by hand before asking Claude's coding tool for help. The company's Claude Enterprise organization already has chat covered by its Business Associate Agreement (BAA) with Anthropic, and he wants the coding and agent tools on employees' computers brought under the same agreement.

The HIPAA configuration does this. It is a Claude Enterprise organization setting that brings Claude Code (local mode) and Cowork (local mode) under the organization's BAA. The Primary Owner must apply it to both products, in addition to activating HIPAA compliance under "Data and privacy" and accepting the BAA. Local mode covers sessions on a member's own computer in the terminal, the Code tab of Claude Desktop, or Cowork in Claude Desktop. Even then, protected health information (PHI) belongs only in features marked Covered.